**Q: `claude -p --environment` fails with "requires a git source, but no GitHub remote was detected". My remote path is `group/subgroup/name` on our own git server. Does that mean only GitHub works?**

No, Claude Code self-hosted environments (public beta, Team and Enterprise plans) can run sessions on repositories outside GitHub. That message appears when the checkout's `origin` remote doesn't fit the required shape, and yours doesn't: the path must have the form `<owner>/<name>`, and a nested path such as `group/subgroup/name` doesn't pass.

The host has a rule too. It must be a domain name such as `git.example.com`, or an SSH alias for one. Using an alias requires Claude Code v2.1.329 or later.